`CLAUDE_CODE_ACCESSIBILITY`, `prefersReducedMotion`, and `theme` are the Claude Code accessibility options for people who don't use a screen reader. The first, an environment variable, serves screen magnifier users. The second, a setting, reduces motion in the interface. The third, also a setting, selects the colors, including colorblind-friendly themes. Someone with one of these needs sets the matching option rather than turning on Claude Code's screen reader mode, which replaces the visual interface with linear text.